**Questions and answers: ISO and SOC 2 credentials for Claude for Work and the Anthropic API**

*Does Anthropic hold a credential for information security management?*
Yes. For commercial products such as Claude for Work and the Anthropic API, Anthropic maintains ISO 27001:2022, whose subject is Information Security Management.

*Is there a credential aimed specifically at AI?*
There is. ISO/IEC 42001:2023 covers AI Management Systems, and Anthropic maintains it for the same commercial products.

*Which SOC 2 type does Anthropic have, Type I or Type II?*
Both. SOC 2 Type I and SOC 2 Type II appear together among the credentials for Anthropic's commercial products.

*Is that the whole list?*
One more item completes it. Alongside ISO 27001:2022, ISO/IEC 42001:2023 and SOC 2 Type I & Type II, Anthropic has a HIPAA-ready configuration with a BAA available, which brings the total to four credentials.

*I use Claude Code with a Pro subscription. Is this list written for me?*
No, it is stated for commercial products. Claude Free, Pro and Max are consumer products, and Anthropic covers them separately, including the case where an account from one of those plans uses Claude Code.

*Where can I read more or obtain the documents?*
Anthropic's Trust Portal provides more information, and requests for copies of compliance documentation are made there.